`raise_for_status()` on the `httpx` response is the first thing that Python code runs after posting a pushed authorization request to `https://auth.claude.com/v1/oauth/par` in Sign in with Claude (beta). On an error it stops the function before the body is read, so the browser is never redirected. Here `response` is the result of `httpx.post`:

```python
response.raise_for_status()  # on an error, do not redirect the browser

return {
    "state": state,
    "nonce": nonce,
    "code_verifier": code_verifier,
    "request_uri": response.json()["request_uri"],  # valid for 600 seconds
}
```